A podcast show-notes tool saves blank records. Its code turns on `"stream": true` in the Claude Messages API, sees a `Message` object in the very first event, and writes that object to the database as the answer.

That first event is `message_start`, and its `Message` always has empty `content`. A stream proceeds in this order:

1. `message_start`, with the empty-content `Message`.
2. A series of content blocks, each delivered through `content_block_start`, any number of `content_block_delta` events, and `content_block_stop`.
3. One or more `message_delta` events, which indicate top-level changes to the final `Message` object.
4. A final `message_stop` event.

The tool should fill in content from step 2, apply every `message_delta` rather than expecting exactly one, and save the record on `message_stop`. Any number of `ping` events might also appear in the stream.